**Q: Our team likes to try new Claude features and betas early. How do Claude Platform on AWS and Bedrock compare on that?**

Claude Platform on AWS typically has features on the same day as the Claude API, and it passes beta features through via `anthropic-beta` headers. Some feature limitations apply to both points, so confirm the feature you care about.

The two Amazon Bedrock offerings follow Bedrock's own release schedule, and the betas you can use are the ones Amazon Bedrock supports. How you request them differs:

- `bedrock-mantle`: the `anthropic-beta` header
- `bedrock-runtime`: the `anthropic_beta` field in the InvokeModel request body

Note the spelling. The header name uses a hyphen, while the InvokeModel body field uses an underscore.